**Oops, I sent last quarter's price list to the Claude Files API instead of the new one. I figured I'd overwrite it in place. What's the Python call?**

Overwriting isn't possible, since files can't be modified or renamed after upload. Upload the correct price list as a new file, then remove the wrong one from your workspace with the Python SDK's delete method:

```python
client.files.delete(file_id)
```

Here `file_id` is the ID of the file you want gone. Check it carefully first, because a deleted file cannot be recovered. The file becomes inaccessible through the API shortly after deletion, though it may persist in Messages API calls that are still active and in their associated tool uses.